**Q: Does Claude Science plugin use get counted as Claude Science spend in every organization, or are some treated differently?**

Some are treated differently. In organizations with restrictions such as HIPAA or customer-managed encryption keys, use of the Claude Science plugin in Claude counts as Chat or Cowork spend, not as Claude Science spend.

That departs from the general rule, under which the rest of a reply counts as Claude Science spend once Claude uses one of the plugin's tools or skills in a chat (plugin use before December 18, 2026 is also counted as Chat or Cowork spend). An admin of an organization with one of those restrictions should look for plugin spend under Chat or Cowork.